The `audit-trail` skill, included in the Wflow plugin for Claude, generates an audit-trail PDF for wflow.com documents. An audit trail here means the event history of a document. The skill applies to documents in the "Sent to ERP" state, whose identifier is `SentToERP`. It works through the wflow MCP and attaches the PDF to each document as a regular attachment.